**Share resources with this group (Claude Enterprise)**

**Share resources with this group** is an option in a group's visibility settings on Claude Enterprise plans. An admin needs to turn it on for a group before users can share skills with that group. Organizations that use custom roles have a further requirement: the role held by the sharing users must have the **Share skills with groups** capability enabled. The organization-level **Share with groups** toggle is off by default, and an admin can enable it. After these settings are on, users can start sharing skills with groups.